**canvas-design skill: what's the workflow, and what files come out?**

The canvas-design skill in Anthropic's anthropics/skills repository lays out two steps for Claude, in order:

1. Design Philosophy Creation, saved as a .md file.
2. Expressing that philosophy by creating it on a canvas, as a .pdf file or a .png file.

The design philosophy is a written aesthetic movement that the artwork then expresses visually. Output is restricted as well: the skill says "Output only .md files, .pdf files, and .png files." The Markdown file holds the philosophy, and the PDF or PNG holds the art.